**Q:** One flaky batch job needs more retry attempts than the rest of my Go app. Do I have to build a second Anthropic client just for it?

**A:** One client is enough. In the Anthropic Go SDK, `option.WithMaxRetries()` works at two levels. Passed to `anthropic.NewClient`, it sets the default for all requests, and `0` disables retries. Passed after the params on a single call, it overrides the client's setting for that request. Without it, the maximum is 2 retries.

```go
client := anthropic.NewClient(
	option.WithMaxRetries(0), // default is 2
)

message, err := client.Messages.New(
	context.TODO(),
	anthropic.MessageNewParams{
		MaxTokens: 1024,
		Messages: []anthropic.MessageParam{
			anthropic.NewUserMessage(anthropic.NewTextBlock("Summarize this log line.")),
		},
		Model: anthropic.ModelClaudeOpus5_6,
	},
	option.WithMaxRetries(5),
)
```

Here the client never retries, except for this call, which allows up to five retries.